No new branch and no altered application files: that is the state of a Claude API project after a latency search that ran with the user away. The experiments were made and timed in a project copy, held in a temporary directory to which the session already had write access. What comes back is a patch file for every change, and the timing code is included. Unattended runs of the claude-api skill's `/claude-api latency-optimize` follow this procedure.